No part of the report may be drafted while research is still under way: that ordering governs one single-company earnings preview workflow in Anthropic's `anthropics/financial-services` repository. Writing can begin only after Phases 1-5, which cover all research and data collection, are finished. The requirement is the Critical Rule of the `earnings-preview-single` skill in the partner-built S&P Global plugin.